`global.anthropic.claude-haiku-5-5` selects Claude Haiku 5.5 on Amazon Bedrock's `bedrock-runtime` endpoint. Its Claude Haiku 4.5 counterpart on that endpoint is `global.anthropic.claude-haiku-4-5-20251001-v1:0`. The leading `global.` is not the only option: both IDs also take a regional prefix in its place. These spellings belong to `bedrock-runtime`, and the `bedrock-mantle` endpoint of Amazon Bedrock uses different IDs for the two models.